Official regulatory databases are where Anthropic strongly encourages people to verify the legitimacy of any offering that claims to involve Anthropic stock. The check belongs before any money is invested. Anthropic pairs it with a second recommendation, which is to seek independent legal and financial advice. Its own published warning about stock scams gives general information only and does not constitute legal or financial advice.